**My impression is that Anthropic thinks agents can suit almost any organization, but that you can't just drop them in without planning. Fair summary?**

That matches what Anthropic says in its guide "Building Effective AI Agents." On the first point, the guide holds that AI agents open up "countless possibilities for organizations of every size and sector." On the second, it cautions that implementing them requires careful consideration of three things: architecture patterns, cost management and operational governance. The architecture patterns that the guide covers run from single agents to multi-agent orchestration, with guidance on matching a specific problem to the right pattern or patterns.